The Cottages plugin for Claude, which finds UK holiday cottages, takes requests written in the user's own words. According to its listing in the Claude marketplace, it responds by showing what is available from over 18,000 quality-checked cottages across the UK. The listing also invites follow-up questions, so a user can ask for more information or check other options.